To see whether the school's new Zoom chatbot server was running, an IT coordinator pasted its address into a browser. The page showed only "Cannot GET /webhook", and he began drafting a bug report.

The Team Chat webhook guide in the Zoom plugin for Claude calls this message normal. A browser sends a GET request, while a webhook, the request that Zoom sends to a bot's endpoint when an event occurs, is a POST. The guide says to test the endpoint with a POST request or through Zoom itself. Its curl example sends such a POST:

```bash
WEBHOOK_BASE_URL="http://YOUR_DEV_HOST:4000"

curl -X POST "$WEBHOOK_BASE_URL/webhook" \
  -H "Content-Type: application/json" \
  -d '{"event":"test"}'
```

This manual request is expected to fail signature verification, and the guide gives "Invalid webhook signature" as the correct response to it.